**We tag chats and sessions, yet every single row in my report has a null tag value. Where do I start?**

Chat and session tags are reported under `tags.claude_apps` in the Usage and Cost Analytics API (beta, header `analytics-usage-cost-2026-08-24`). When all rows come back `null`, check three things:

1. The request groups by `tags.claude_apps[<key>]`, where `<key>` is your tag key.
2. Your code reads the value from `claude_apps`, spelling the tag key the way it's stored. That stored spelling is the one that rows show.
3. The tag is allowed on chats and sessions.

If only some rows are `null`, that's a different situation, since rows with no value are expected.